`await runner` closes the streaming pattern for the beta tool runner in Claude's TypeScript SDK, appearing after the loop over turns. Before it, an outer `for await` takes one `messageStream` per turn, an inner `for await` reads that stream's events, and `await messageStream.finalMessage()` fetches the turn's accumulated message. The runner in this example calls `claude-opus-5-6` with `calculateSumTool`, a tool built with the SDK helpers.

```typescript
const client = new Anthropic();
const runner = client.beta.messages.toolRunner({
  model: "claude-opus-5-6",
  max_tokens: 1024,
  messages: [{ role: "user", content: "What is 15 + 27?" }],
  tools: [calculateSumTool],
  stream: true
});

for await (const messageStream of runner) {
  for await (const event of messageStream) {
    console.log("event:", event);
  }
  console.log("message:", await messageStream.finalMessage());
}

console.log(await runner);
```